A document-drafting platform built on Claude was told by Anthropic that its end customers apply for zero data retention (ZDR) through an enrollment link, which opens Anthropic's Verification Portal. A developer writes logic that gives a customer ZDR as soon as the customer says the application is submitted.

That trigger fires too early. Before the platform gives ZDR to an end customer who applied, it should check that the customer's data retention exemption is `active`. ZDR comes with its own conditions and its own status field. Linking a user profile, the record that identifies the customer's traffic, to the customer's organization approves nothing on its own either.

The developer should change the condition so that neither a submitted application nor a completed link turns the setting on. The product gives ZDR only after it sees the exemption as `active`.